Two Claude Tag Bundles with 150 different plugins apiece each stay below 200, yet a session that uses both won't load all 300. Loading ends at 200 because the total is taken over all of a session's Bundles together. This is the session plugin limit, one of two plugin limits for Bundles in the Claude Tag API, a beta offered only to Claude Enterprise organizations. The other limit, also 200, covers distinct IDs in a request that adds a plugin.